A construction firm buys its software through cloud providers and holds accounts with several. Its developer is planning a site-planning agent on Managed Agents whose tool returns crane specification sheets, each labeled with its origin and heading, and has to pick a home for it.

Those labeled sheets are `search_result` content blocks. Among cloud offerings, their use in Managed Agents is listed for two: Claude Platform on AWS and Claude Models on Google Cloud (Anthropic managed), both with all models. It is not listed for Amazon Bedrock, Amazon Bedrock (bedrock-runtime), Claude Models on Google Cloud (Google managed) or Microsoft Foundry, which show the Messages API only. The provider's name therefore doesn't settle the choice; the exact offering does.

On either listed platform, the blocks go only in tool results and must include `citations` with `enabled` set to `true`. The `agent.message` events won't contain citations.